`/loop` is a Claude Code command that runs a prompt or a slash command on a recurring interval. It was added in version 2.1.71 (March 7, 2026), together with cron scheduling tools for recurring prompts within a session.

```
/loop 5m check the deploy
```

Version 2.1.72 (March 10, 2026) added the `CLAUDE_CODE_DISABLE_CRON` environment variable, which immediately stopped scheduled cron jobs mid-session.